**Functional quality: successful calls and useful errors**

Functional quality is the part of Anthropic's connector directory review that looks at how an MCP server behaves when called. Every tool must return a successful response when it receives valid parameters. Generic errors with no detail, such as "Internal Server Error" or "Bad Request", fail review. When input is invalid, the server is expected to catch it through validation and return an actionable error message rather than silently accept the bad data.